Suppose only one inference worker should call the Claude API, but its Anthropic federation rule uses the pattern `spiffe://prod.example.com/*`. Every other workload in the `prod.example.com` SPIFFE trust domain then matches the rule too. Narrowing the `match` block fixes this: drop the trailing `*` and write the worker's complete SPIFFE ID, such as `spiffe://prod.example.com/ns/inference/sa/worker`, as the value of `subject_prefix`.